**Briefing: the Xsolla AI Toolkit plugin for Claude**

*What it is.* The Claude marketplace on claude.com lists a plugin named Xsolla AI Toolkit. Its listing calls it an Xsolla agent skills toolkit and describes guided, end-to-end workflows in seven areas: merchant setup, catalog design, Login/NewID, Pay Station, webhooks, storefront build and shop branding. According to the listing, the toolkit calls Xsolla REST APIs directly.

*What comes with it.* The plugin has nine components. One is a connector, Xsolla Docs, which connects to xsolla.mcp.kapa.ai. The other eight are skills:

- catalog-design
- headless-checkout-integration
- login-setup
- login-styling
- merchant-setup
- production
- shop-setup
- webhooks-impl

*Where a full build begins.* Among the eight, shop-setup acts as orchestrator and entry point. Its target is a complete Xsolla Headless Shop, which the listing defines as an AI-assembled storefront made from three parts: Login, the Store API and the Headless Checkout SDK. The skill's description carries the words "START HERE" for any request to build a shop end to end.

*Where accounts and keys are handled.* A user who has no Xsolla merchant account yet is served by merchant-setup, a guide to setting up a new account and obtaining API credentials. Its description says to use it whenever a user needs to create an Xsolla Publisher Account or get API keys.

The two skills with "setup" in their names that are most easily confused therefore differ in scope: shop-setup is about the whole storefront, and merchant-setup is about the account and its credentials.